An orchard's irrigation scheduler is being refactored by an agent. The work touches only local code, so the developer wants the standard tools available and browsing switched off, without listing every tool one by one.

In Claude Managed Agents, the built-in tools come from one `tools` entry of type `agent_toolset_20260401`. Its `default_config` sets the defaults, and `configs` adjusts individual tools by name. This is the TypeScript SDK entry for `client.beta.agents.create`:

```typescript
{
  type: "agent_toolset_20260401",
  default_config: { enabled: true, permission_policy: { type: "auto" } },
  configs: [
    { name: "web_fetch", enabled: false },
    { name: "web_search", enabled: false },
  ],
}
```

The web tools should be enabled only when the job as described needs the web. Under the `auto` policy, a call can pause for approval: unattended runs answer `deny`, and no client should answer `allow` to every paused call. Entries of `type: "custom"` can share the same `tools` array.